**Q: Two groups back to back for Agent Battle. How do I clear the leaderboard between them?**

Everything happens in `/admin`, the host's web panel on the event server for Agent Battle, the Claude Managed Agents workshop in Anthropic's `cwc-workshops` repository. If you want to keep the first cohort's results, click **Download backup** first. Next click **Reset board**, and then re-open the scoring window for the next group, because scores only count while the window is open.

The same **Reset board** button is also the runbook's fix when the board holds junk or test rows before the event starts.